**Migration checklist: moving a Claude Managed Agents agent from the Claude API to Amazon Bedrock**

Use this list before you move an agent that relies on the agent toolset, the built-in tools that Claude calls on its own during a session. You enable the full set with `agent_toolset_20260401`.

1. **Confirm that the destination offers the feature.** The Managed Agents API carries the toolset on the Claude API, on Claude Platform on AWS and on Amazon Bedrock. All three list it as beta for all models.
2. **Check which AWS platform you mean.** Claude Platform on AWS and Amazon Bedrock are separate entries. An agent that moves to Claude Platform on AWS keeps both web tools, because Amazon Bedrock is the only platform of the three without them.
3. **List the tools that your agent depends on.** The toolset has eight: `bash`, `read`, `write`, `edit`, `glob`, `grep`, `web_fetch` and `web_search`. The last two are the ones missing on Amazon Bedrock.
4. **Replace the search step.** If the agent looks things up with `web_search`, plan to use AWS's Web Search Tool instead. An agent on Amazon Bedrock reaches that tool through Amazon Bedrock AgentCore Gateway.
5. **Review URL retrieval separately.** `web_fetch` gets the content at a given URL, which is a different job from searching. It is absent on Amazon Bedrock too, so find every prompt and workflow that assumes the agent can call it.
6. **Keep the beta requirement in the plan.** The toolset requires the beta header `managed-agents-2026-04-01`. Switching models during the move does not change the release status, since the toolset is in beta whichever model the agent uses.